**Does every Inference hooks error feed the breaker?**

*I believed any entry in Recent errors moves us closer to a trip, even while we're only shadowing. We have some `DlpWebhookBlockedError` and `DlpWebhookRelayError` entries.*

Neither of those counts toward the circuit breaker, which stops enforcement after sustained failures attributable to your AI security server.

`DlpWebhookBlockedError` means no request was sent, because the endpoint URL isn't `https://` on port 443 or can't be parsed. `DlpWebhookRelayError` has the category `relay_error`: the failure happened inside Anthropic's systems, and your server usually wasn't contacted.

Shadowing removes the concern entirely. In shadow mode, where Claude Enterprise Inference hooks collect your server's verdicts but a deny blocks nothing, no error of any type counts toward the breaker.